# How to tailor the Claude Small Business plugin to your company

The Small Business plugin is a bundle of skills (instructions for specific tasks) and the connectors those skills read from. It is available in Claude on the web and in the Claude desktop app on Pro, Max, Ultra, Team and Enterprise plans. Its skills arrive with defaults written for a typical small business, and these steps replace them with your own context.

1. Start a new conversation and type this prompt in the chat bar:

```
Customize the "small-business" plugin for me based on my company.
```

2. Answer Claude's questions about what your business does, who works with you and what is hardest right now. Claude rewrites the plugin's defaults to match.
3. Name the tools you really use. Each skill's listed tools are only defaults, and during customization you can point a skill at a different payment processor, accounting tool or CRM. The `crm-autopilot` skill, for example, keeps a CRM current from emails, calls and meetings and flags deals that have gone quiet. By default it uses tools such as HubSpot, Salesforce, Zoho CRM, Gmail, Google Calendar and Zoom. Pointed at another CRM, it reads from that one instead.
4. Select **Save plugin** on the file card that Claude shows. This adds the customized version to your account, and from then on the skills carry your industry, team size, priorities and the way you like things done.
5. Keep refining as you work. After seeing a skill's output, you can tell Claude at any time what you would like to be different. When Claude shows the updated version, save the plugin again.